Three contractors left Ingrid's agency last month, and as IT administrator she still has to bill their Claude spend back to the right client accounts. The Claude API's Get Cost By Dimension endpoint, `GET /v1/organizations/analytics/cost` with `group_by[]=actor`, keeps that link. It is in beta and requires `anthropic-beta: analytics-usage-cost-2026-08-24`.

Each `user_actor` carries a `deleted` boolean. It is true when the account has been deleted, and also when the user is no longer a member of the organization or its associated organizations, for example after their membership was removed or they were deprovisioned through the identity provider. So `deleted: true` does not prove that the account itself is gone.

The `user_id` stays populated for reconciliation in both cases. Ingrid joins her billing records on `user_id` rather than on `name` or `email_address`, which may be replaced or null for departed people.